**Where registry tokens belong under the Claude Code HIPAA settings example**

Registry tokens should live in the variables that the Claude Code HIPAA settings example hides, and an organization should check its computers for tokens left in certain package-manager files. Those files stay visible in the shipped sample, since hiding them prevents Yarn and Bun from starting. The three files to check are:

```
~/.yarnrc
~/.yarnrc.yml
~/.bunfig.toml
```